**Q: We're setting up workload identity federation so that Anthropic trusts tokens from our GitHub Actions runs. What do I put for the issuer URL and the name?**

Set `issuer_url` to `https://token.actions.githubusercontent.com` and use a slug such as `github-actions` for `name`. Those are the values in the GitHub Actions example for the Claude API's beta Create Federation Issuer endpoint, `POST /v1/organizations/federation_issuers`, which registers a trusted OIDC issuer for your organization.

The `issuer_url` must match the `iss` claim of incoming JWTs exactly, so copy it precisely. The `name` accepts lowercase letters, digits and hyphens, and it must be unique within the organization, because a duplicate returns 409. Authenticate with an OAuth access token that has the `org:admin` scope, since Admin API keys are not accepted.